A crew inspecting potholes needs a form with severity, surface type and photo fields, bound to a new layer so that collection can begin. A team holding a CSV of asset locations wants those points on a new layer, colored by condition rating. Both jobs appear as example requests to Claude in the marketplace listing for GIS Cloud, the first under "In the field" (using a Mobile Data Collection form) and the second under "On the map."